"Show me the small brown bird that bobs its tail near streams" is the kind of search a birdwatching app's developer wants to answer, even when no field-guide entry uses those words. She needs text embeddings, which are numerical representations of text that measure closeness of meaning, and she looks for an Anthropic model that produces them.

Anthropic does not offer its own embedding model. Claude Platform's embeddings guide points to Voyage AI by MongoDB as one provider and advises assessing several vendors. Access to Voyage AI models begins with a model API key created in MongoDB Atlas:

1. Sign up for a MongoDB Atlas account, or log in to an existing one.
2. Inside the Atlas project, select **AI Model APIs** in the navigation bar.
3. Click **Create model API key**.
4. Give the key a name.
5. Click **Create**.

That key then authorizes her embedding requests.